# Two time zone settings compared: the daily-brief deployment

`America/New_York` appears twice in `agents/daily-brief/deployment.md`, the deployment file of the daily-brief quickstart in anthropics/claude-quickstarts. The quickstart is a Claude Managed Agents scheduled deployment, and the two mentions do different jobs.

The split follows the file's layout. Its YAML frontmatter holds the settings (the agent, where and when it runs, its memory and its spending cap), and the body underneath is sent as the first message of each run.

| | Schedule `timezone` | Time zone in the body |
|---|---|---|
| Location | Frontmatter, under `schedule` | Message text below the frontmatter |
| Purpose | Sets when the run fires | Tells the agent which zone to use for dates |
| Shipped value | `America/New_York` | America/New_York |

**The firing time.** The schedule is a cron schedule:

```yaml
schedule:
  type: cron
  expression: "32 7 * * 1-5"
  timezone: America/New_York
```

The expression means weekdays at 07:32, and the `timezone` key places that 07:32 in New York time.

**The dates.** The body states: "The reader's time zone is America/New_York. Work out every date in that zone." One date that the agent must work out is in the edition's title. The same message asks it to write today's brief, to follow its run steps in order, and to title the edition "Daily brief, <weekday> <month> <day>".

For a reader in another zone, there are two places to look. Editing only the `timezone` key moves the firing time while the message still names America/New_York for dates. Editing only the body changes the instruction about dates while the schedule keeps firing at 07:32 in New York.